**Q: Where's the switch to make Claude ask before using a connector tool? I thought I set it, then it ran without asking.**

The setting is called "Always ask," and you configure it on the web or in Claude Desktop:

1. Go to Customize > Connectors.
2. Select the connector.
3. Open the Permissions tab, which lists Tool permissions.
4. Choose "Always ask" on the row for that tool.

One possible reason it ran anyway is an override. Picking "Always allow" for the tool, or for the group it belongs to, replaces "Always ask," even if you picked it inside a chat or on your phone. The option is rolling out gradually on Pro, Max, Ultra, Team, and Enterprise plans, and isn't fully supported in Dispatch or research yet.